# One beta header for Managed Agents and its dynamic workflows

Claude Platform uses beta headers to give developers access to experimental features and new model capabilities before those become part of the standard API. A developer opts in by sending the header's value with a request.

Dynamic workflows are a case of this mechanism. The feature belongs to Claude Managed Agents and lets an agent write a workflow, meaning a program that runs other agents, collects what each returns and combines the results. The agent can then start a workflow run, which the server executes in the background. A developer who wants an agent to do this has to send the following beta header value:

```
managed-agents-2026-04-01
```

The name refers to Managed Agents, the product that contains dynamic workflows. No second header specific to workflows is listed as required, so an integration that already sends the Managed Agents header has the only beta header that the feature calls for. Whether an agent may use dynamic workflows is then controlled by the `workflows` setting in its `multiagent` block, which the C# and Go SDKs spell `Workflows` and `Multiagent`.

Model choice does not remove the requirement. Dynamic workflows are in beta on every model, so an agent on `claude-haiku-5-5`, one on `claude-sonnet-5-6` and one on `claude-fable-5-2` all need the same header. The same holds across platforms: the status is beta on the Claude API, on Claude Platform on AWS, and on Claude Models on Google Cloud (Anthropic managed). There is no model on any of them for which the feature has left beta.